Conditions, allowlists and per-statement attribution go beyond what `disabled_features`, the Claude Office add-in's plain list of locked feature slugs, offers. For those, an admin writes IAM-shaped allow/deny statements in a JSON array under `access_policies`, the successor key, which also handles everything the older list does. The work usually requires label GUIDs from Purview. For that reason the claude-for-msft-365-install plugin provides a guided access-policies command, and its output is supplied as an additional key when generating the manifest.